Whether an RSA-keyed certificate authority (CA) works for a Claude Enterprise MCP tunnel depends on which certificate option you use. RSA of at least 2,048 bits is allowed, alongside ECDSA, with the option called "Your own server certificate". RSA is ruled out with "Your own CA", which takes only an ECDSA key that has no passphrase.